A QA engineer's test fails because it expects an agent's lookups to show up in the same sequence as the list in the script that Claude wrote. The right IDs are all present, but shuffled.

That can happen with Programmatic Tool Calling (PTC) on the Claude API, where Claude writes code that calls tools inside the Code Execution environment. Calls launched in parallel from code do not necessarily appear in the order the code created them. The November 2025 Claude Cookbook example, in Python with `claude-sonnet-4-6`, shows it. Claude's script defined `exceeded_ids = ['ENG001', 'ENG003', 'ENG007']` and ran `get_custom_budget` for each through `asyncio.gather`. The Tool Use blocks in the response were ordered ENG003, ENG001, ENG007. The test should identify each call by its input, such as `{"user_id": "ENG003"}`, or by its `toolu_` ID, and not by position.